**Decision guide: Helm or Docker Compose for an MCP tunnel in Claude Enterprise**

Two setup paths exist for an MCP tunnel in Claude Enterprise, and the place where the tunnel stack will run decides between them.

- **The target is a Kubernetes cluster.** Use Helm. Teams that deploy with Argo CD or `kubectl apply` (including Kustomize) follow the Helm instructions for an upgrade wherever their tool has none of its own.
- **The target is a Linux host.** Use Docker Compose. Its upgrade commands run in the install's deployment directory.

Either path includes a test tool call as part of setup.

A team that already runs the research preview's Helm chart 2 faces the same choice when it replaces that tunnel. The tunnel's page in claude.ai shows "This is a beta tunnel", and an in-place upgrade isn't possible, so the team follows the Helm or Docker Compose setup next to the old install, up to and including the test tool call. Chart 2 is itself called `mcp-tunnel`, and that is also the old install's default name. The new install uses `mcp-tunnel-3` in each step and command, and it keeps its files in a directory of their own.

Expect the list of images to grow in the move. Chart 2 came without any tunnel client image. The current release has `tunnel-client` in addition to its proxy, `tunnel-gateway`. Helm, Argo CD and Docker don't check Anthropic's release signatures, so verify them before each install or upgrade, whichever path you chose.